**Q: I already have my PDF as a base64 string. I assumed I'd paste it into the prompt text next to my question. Is that how Claude's Messages API expects it?**

The PDF gets its own content block, separate from your question. Make the user message's `content` a list: first a `document` block whose `source` has the type `base64`, the media type `application/pdf` and your string as `data`, then a `text` block with the question. In Python, with `base64_string` holding the encoded file:

```python
messages = [
    {
        "role": "user",
        "content": [
            {
                "type": "document",
                "source": {
                    "type": "base64",
                    "media_type": "application/pdf",
                    "data": base64_string,
                },
            },
            {"type": "text", "text": "What's in this document? Answer in a single sentence."},
        ],
    }
]
```

Pass this list as the `messages` argument of `client.messages.create` in Anthropic's Python SDK.